# Five assumptions that break Compliance API integrations

Each belief below sounds reasonable, and each one misreads how Anthropic's Compliance API uses 404 `not_found_error`.

**"A chat the user deleted will return 404."** It does not. A chat deleted by its user in claude.ai is still listed and readable, with `deleted_at` populated and no message content. Its attached files usually go with it (there are exceptions), and they leave no `claude_file_deleted` activity. The evidence to search for is the chat's `claude_chat_deleted` activity.

**"`Chat conversation not found` proves deletion."** A hard delete through the API or a retention-policy removal can cause it, but so can a chat that sits in an organization the calling key cannot read. Check the ID against a recent `claude_chat_created` or `claude_chat_viewed` activity.

**"The error echoes the ID I sent."** A request for a `claude_file_...` ID fails with a body like `File not found: 0d3b8f72-6c1e-4a59-b2de-7f4c9a1e5b60`. That value is the file's underlying UUID. File endpoints and generated-file endpoints both answer this way when the file was deleted or does not exist in an organization the key can read.

**"File IDs are stable."** A `claude_proj_file_...` ID changes on every save. One captured before the last save usually returns `No file is found with the provided id.` while the file is intact. The current ID comes from `GET /v1/compliance/apps/projects/{project_id}/attachments`.

**"A valid API key covers every read."** Reading a flagged message requires an access token for flagged messages instead of a key. If such a read returns a bare `Not found`, send the token, keeping in mind that other causes exist.